Running a SQL statement or a transaction against Lakebase Postgres, looking at how a table is defined, or producing a diff between table schemas are all tasks that can be asked of Claude in plain language. The Claude marketplace entry that provides them is the Neon connector, whose description names running SQL and transactions on Lakebase Postgres and inspecting and diffing table schemas among its capabilities.